**Worked Example: Reading a Reconciliation Sheet from the month-end-prep Skill**

Suppose a shop owner opens the xlsx workbook in a close packet, the pair of files that the month-end-prep skill in Anthropic's small-business plugin prepares. The Reconciliation sheet places ledger deposits side by side with settlements from a payment processor, which is PayPal, Shopify, Square or Stripe.

Each row has seven columns: Date (Ledger), Amount (Ledger), Processor, Date (Processor), Amount (Processor), Delta and Status. The processor date is the arrival date, and the processor amount is the net payout. Delta is the ledger amount minus the processor amount. In an illustrative row, a ledger deposit of USD 1,250.00 against a Stripe net payout of USD 1,200.00 gives a Delta of USD 50.00.

The owner then scans the Status column by color. Green fill means RECONCILED. Yellow fill covers DATE_MISMATCH and UNRECONCILED_IN_LEDGER, and red fill covers MISSING_IN_LEDGER and UNMATCHED_DEPOSIT.

One yellow row reads `UNRECONCILED_IN_LEDGER`. That status marks the bank-feed case: the payout exists as a ledger line but has not yet been matched to a document. The skill's format reference calls this "the usual Xero shape."

Turning to the Action Items sheet, the owner finds any open flags from the skill's checklist. Every row there gives a Category, the transaction Date, the Amount in the business's currency, the Vendor / Customer name, and a Description of what is wrong and what to do. The category is one of Needs Attention (uncategorized or unreconciled), Missing Receipt, Duplicate or Reconciliation Flag. Had nothing been open, the sheet would hold a single row: "No open action items — books are clean."